Advolve co-founder João Sobreira credited Claude with the scale at which his company's advertising platform operates. “Since Claude powers our platform’s central reasoning, we can efficiently manage millions of advertisements simultaneously due to its processing speed,” he said in Anthropic's case study, which does not specify a model version. He added that integrating Claude was straightforward, which let the team focus immediately on building its specialized workflows and features.